# On-call runbook: async tools rejected for the model or the organization

**Scope.** Claude Messages API requests that use async tools, meaning that they have the wait tool, a running result (`status: "running"`), or a late result (one that follows an earlier result of the same call). Each error below is a 400 `invalid_request_error`, returned before Claude is called.

**1. `does not support async tools`.** The request's own model lacks support. Switch to a model that supports async tools. If the model must stay, use the conversion procedure.

**2. `uses async tools, which that model does not support`.** Inspect the `fallbacks` list; one unsupported model is enough to cause this. Remove each one or replace it with a supporting model. When no model remains, leave `fallbacks` out of the request.

**3. `cannot be used as an advisor in a request that uses async tools`.** Set the advisor tool's `model` to an advisor model that supports async tools, or remove the advisor tool from `tools`. When `messages` have thinking blocks, either edit can fail the prefix check. Removal has further conditions for multi-turn conversations, so check those first.

**4. `not available for HIPAA-configured organizations`.** The organization has HIPAA readiness enabled, and async tools aren't available to it. Use the conversion procedure.

**Conversion procedure (errors 1 and 4).**
1. End every running call.
2. Replace each async call's first result with one final result that holds the output Claude should keep, without text saying that the call is running.
3. Delete the late results and any `user` message left empty. If `messages` now end with Claude's response, append a `user` message.
4. Remove the wait tool from `tools`, plus any `tool_addition` or `tool_removal` block that refers to it.

Removing the wait tool invalidates the prompt cache from the start. With thinking blocks in responses, these edits can also fail the prefix check.